**Where an individual can begin with Claude**

Marisol runs a small pottery studio and has never typed a message to an AI assistant. Friends keep telling her to try Claude, but she wants a guided way in that is meant for one person and assumes no earlier experience.

Claude Academy has a collection for her situation, called "Claude for personal use." Its purpose is to help an individual make Claude part of how they think, how they learn, and how they get things done, and it starts from the very first conversation. Marisol therefore doesn't need to have chatted with Claude before she opens it.

She can find the collection at https://academy.claude.com/collections/claude-for-you. Its opening group, "Start here," is the natural place for her to begin.